A release gate built as a `PreToolUse` command hook in Claude Code, meaning a script that runs before a tool call, can go wrong in three ways: it may fail to launch, it may run past its timeout, or it may finish with an exit code that wasn't expected. To have the tool call stopped in each of those cases, add `"onFailure": "block"` to the hook entry beside `type` and `command`. The field is available from Claude Code 2.1.295 onward.